**Don't report the rollout as done yet**

A project lead who forwards Anthropic's approval email as proof that the safeguards are running is ahead of events. At that point the company has only become eligible. Terms still have to be accepted and a workspace still has to be set up, and only with both finished is Enterprise Frontier Safeguards (EFS) turned on. EFS is a beta program, and this sequence holds for Claude Platform, Claude Platform on AWS and Claude Models on Google Cloud (Anthropic managed).